**We're pausing an organization plugin during a product rename and want it back later. Can I fire off all the Claude Enterprise Plugins API "hide" requests concurrently to save time?**

Send them one after another, not in parallel. You are right to avoid deletion, which is permanent. The reversible route for an organization-owned plugin has two steps:

1. Set its organization-wide installation setting to `not_available`.
2. Read `GET /v1/organizations/plugins/{plugin_id}/installation_settings`, then remove each group setting it lists or set it to `not_available`.

Step 2 matters because a group's setting overrides the organization-wide value for that group's members. The writes need the `write:plugins` scope. One gap remains: these steps do not stop a plugin that is already in a Claude Tag Bundle from loading there.